A user who says "the disk is full", asks "why is my Mac full", or wants to "free disk space" or "clean up the Mac" is making the kind of request that one particular skill is meant for. The same holds for "stale worktrees", "remove old worktrees" and "install the hygiene agent". These phrases are among the listed requests for using `mac-agent-hygiene`, the skill included in the MSApps Mac Agent Hygiene plugin in the Claude marketplace.